**Q: Can the agent run shell commands in the Cloudflare Worker self-hosted sandbox demo from claude-quickstarts? I assumed bash worked there like everywhere else.**

No, that demo has no working shell. Its `bash` tool is a stub that returns "not available". The file tools do work: `read`, `write`, `edit`, `glob` and `grep` all operate on a `Map<string, string>` held in the Durable Object that runs the session. An agent can write a file, read it back and search it, but it cannot execute a command. If you need a real shell, the demo's README in anthropics/claude-quickstarts points you to one of the other self-hosted sandbox variants: Containers, Vercel, Modal or Daytona.